An interactive-fiction engine lets its backend polish the story so far, rewording old narrator turns and dropping stale instructions before each new call. Calls to Claude Fable 5.1 have started failing with this text:

```text
bound to a different conversation
```

The remedy is to keep the conversation history append-only: add new entries to the end of `messages` and leave earlier ones as they are. Send each assistant turn back exactly as the Claude API returned it. Deleting or rewriting an earlier entry counts as an edit to earlier turns, and it invalidates the thinking blocks that came after it. The rule covers any harness (the code that manages the loop around the model) that edits earlier turns between requests, so the engine's polishing step should stop touching past messages.